Luis is winding down an old deployment pipeline and wants to retire what it used in his Claude Platform organization: a federation issuer, a federation rule and a service account. He drafted a teardown script that assumes each one can be deleted like a file, then found no such method.

In the Anthropic Python SDK these three resources have an `archive` method and no listed `delete` method. Each `archive` call takes the resource's ID.

```python
# client is the SDK client
issuer = client.organization.federation.issuers.archive(federation_issuer_id)
rule = client.organization.federation.rules.archive(federation_rule_id)
account = client.organization.service_accounts.archive(service_account_id)
```

Every call is a POST to the resource's ID path with `/archive` added, such as /v1/organizations/service_accounts/{service_account_id}/archive or /v1/organizations/federation_rules/{federation_rule_id}/archive. The return value has the resource's own type: a `FederationIssuer`, a `FederationRule` or a `ServiceAccount`. Luis rewrites his teardown script around these three calls.